An analytics developer wants to know how long each tool call in her Python agent takes. She has been pairing "before" and "after" log lines by their order, and she doesn't trust the pairing.

The Claude Agent SDK supplies a reliable key. A hook is a callback that runs on an agent event: `PreToolUse` fires on a tool call request, and `PostToolUse` fires when the call succeeds. The second argument to every callback is the tool use ID, which correlates those two events for the same tool call. Its type is `str | None` in Python and `string | undefined` in TypeScript, so her code checks that it is present:

```python
import time

started = {}

async def before(input_data, tool_use_id, context):
    if tool_use_id is not None:
        started[tool_use_id] = time.time()
    return {}

async def after(input_data, tool_use_id, context):
    if tool_use_id in started:
        print(time.time() - started.pop(tool_use_id))
    return {}
```

She registers `before` on `PreToolUse` and `after` on `PostToolUse`.